The procedure-coding skill in Anthropic's anthropics/healthcare repository limits how long Claude searches for any single CPT or HCPCS Level II code. It considers one or two searches per item sufficient. When the right code is missing from the first results, Claude is to refine the query once, using more specific wording from the clinical note, and after that either commit to a code or move on. The instruction ends with "Do not loop on the same item."